A board vote can be recorded as unanimous or as counts for, against and abstaining. In either case it is introduced by "Upon motion duly made and seconded, the following resolution was adopted," and the resolution itself then appears in the user's house wording. That passage is used only when an agenda item ends in a resolution; every item first identifies who presented, reported on or led discussion of the topic and summarizes the discussion. This is the agenda-item template of board-minutes, a skill in the corporate-legal plugin of Anthropic's claude-for-legal repository.